Protecting children's data and maintaining trust are responsibilities that made safety paramount when the education company ClassDojo chose an AI model. By the company's account, Claude (version not stated) stays within age-appropriate guardrails without constant supervision, deals gracefully with inappropriate prompts and maintains context better. That claim appears in Anthropic's case study and belongs to Brendan Kereiakes, ClassDojo's Product Lead for Core, Growth & Teacher AI.